**`content_sha256` mismatch**

A `content_sha256` mismatch occurs when the hash sent as the precondition of a memory update differs from the content hash currently stored in the Claude Managed Agents memory store (beta). In that case the update isn't applied. The caller's next step is to read the memory again, work out the edit against the text that is there now, and retry with the freshly read hash.